A sales manager noticed that a message he expected to be filed away was still in his inbox, and nothing had told him why. The automation had hit an error while archiving it, and he never saw that error.

His assistant is built on the Claude Agent SDK email-agent demo (anthropics/claude-agent-sdk-demos), where listeners are TypeScript scripts that act on emails through a `context` object. Handlers should deal with errors from context methods themselves by wrapping the calls in try-catch:

```typescript
export async function handler(email: Email, context: ListenerContext): Promise<void> {
  if (!email.from.includes("important@email.com")) return;

  try {
    await context.archiveEmail(email.messageId);
    await context.notify("Email archived successfully");
  } catch (error) {
    console.error("Failed to archive email:", error);
    await context.notify("Failed to archive email", { priority: "low" });
  }
}
```

The catch block logs the error for the developer and sends the manager a low-priority notification about the failure.